**Q: Where do I set `service_tier` in Managed Agents? Can't find it.**

You can't find it because Managed Agents doesn't offer service tiers, and that includes Priority Tier, the tier that prioritizes an organization's requests over all others. On the Claude API, the Messages API is where service tiers are available, on select models. There, `service_tier` accepts `"auto"` (the default) or `"standard_only"`.

If a workload must draw on your Priority Tier capacity, send it through the Messages API. Even there, it needs an existing Priority Tier commitment: service tiers are a legacy feature, and commitments are no longer available for purchase, though current holders keep access through their contract end date.